**A sign-in that takes longer than Claude Code waits**

Chidi uses Claude Code on Amazon Bedrock, with `aws-vault` supplying his credentials. It opens a browser for SSO sign-in, and by the time he has found his phone and passed MFA, the request has failed with `AWS default-chain credential resolve timed out`.

Claude Code waits `60000` milliseconds by default for the AWS default credential provider chain to produce credentials. `CLAUDE_CODE_AWS_CHAIN_RESOLVE_TIMEOUT_MS` changes that wait, and raising it is appropriate when a step in the chain legitimately needs longer, as a browser-based SSO sign-in with MFA can. Chidi allows three minutes:

```bash
export CLAUDE_CODE_AWS_CHAIN_RESOLVE_TIMEOUT_MS="180000"
claude
```

The variable applies on Amazon Bedrock, Claude Platform on AWS and the Mantle endpoint. It requires Claude Code v2.1.207 or later.